A machine-parts supplier in Stuttgart exchanges messages with a factory in Busan. The developer of their shared chat tool wants each German message shown in Korean, and his first prompt says only "translate this."

For translation between two specific languages, Claude should be told both the language of the input and the language of the output, since explicit languages improve reliability. The prompt can also ask for nothing but the translation. In Python, using the system prompt of the Messages API with Claude Opus 5.6:

```python
client = anthropic.Anthropic()

message = client.messages.create(
    model="claude-opus-5-6",
    max_tokens=1024,
    system="Translate the user's message from German to Korean. Respond with only the translation.",
    messages=[{"role": "user", "content": "Die Lieferung kommt am Montag an."}],
)
```

For replies from Busan, the same instruction works with the two language names swapped.